A game studio runs a mixed fleet: artists on Macs, tools programmers on Windows, and a few Linux workstations and Linux build servers reached over SSH. Tomasz, the studio's administrator, pushed one Claude Desktop configuration to everyone and assumed Claude's shell commands in Code sessions were now fenced in the same way on every machine.

They aren't, because the Code session sandbox depends on the kind of machine. On macOS, both the network sandbox and the filesystem sandbox apply. On Linux devices and Linux SSH hosts, the sandboxes need two packages, `bubblewrap` and `socat`; where they are missing, commands run unsandboxed. On Windows devices, Claude Code doesn't sandbox shell commands at all.

Tomasz therefore checks each kind of machine separately. The Macs are covered, the Linux workstations and build servers need the packages prepared, and the Windows machines run commands without a sandbox.